`set_str`, not `set_blob`, is the call required for writes to NVS (the device's stored key-value settings), according to the m5-onboard skill in Anthropic's cwc-makers plugin. The rule applies to the `boot_option` setter in `install_apps.py`. The UIFlow firmware's startup calls `nvs.get_str()`, and ESP-IDF tags blob and string entries separately. A blob-tagged key therefore returns `ESP_ERR_NVS_NOT_FOUND` to `get_str`, and the M5Stack device boot-loops. If a prior attempt wrote a blob, the fix is to call `nvs.erase_key(name)` before `set_str`.